**Only prompt injection, right?**

*A colleague described risk detection on self-hosted Claude Managed Agents as a prompt injection scanner that outputs a yes or no.*

Your colleague has both the scope and the output too narrow. Risk detection, the daily review of agent sessions on a self-hosted Claude Managed Agents server, checks a number of risk categories. They include data exfiltration, credential misuse, prompt injection, and sandbox escape, so prompt injection is one of several.

The result is a finding, and each finding has three parts: what the agent did, the evidence, and a recommended fix. You can read the evidence to judge the flagged behavior yourself and use the recommendation as the starting point for correcting it.